**Two questions for a Bedrock deployment that wants to resume turns**

First, does the workload run in AWS GovCloud? If so, neither Amazon Bedrock nor Amazon Bedrock (bedrock-runtime) offers pausing and resuming there. Second, does it call bedrock-runtime through Converse? Only InvokeModel works. Within those limits the capability is in beta on both Bedrock options, as it is on Microsoft Foundry, Claude Platform on AWS, the Claude API, and Claude Models on Google Cloud, whether Google managed or Anthropic managed. Its name is Resumable Messages.